# Team briefing: installing Blast Radius alongside other mods

**Subject.** Blast Radius, a Claude Code mod from the claude-code-playground repository. It holds risky shell commands such as `rm -rf` and shows a report with Proceed and Cancel buttons.

**Install and removal.** The repository's `claude-code/mods` folder works as a local marketplace. From inside it, run:

```bash
claude plugin marketplace add ./
claude plugin install blast-radius@claude-code-playground-mods --scope user
```

To take the mod out again:

```bash
claude plugin uninstall blast-radius@claude-code-playground-mods --scope user
```

**Screen conflict.** The same folder holds Replay Theater and Token Weather, which draw in the band above the prompt. Blast Radius falls back to that band when the terminal is too narrow for its side pane, which needs about 144 columns or more. The band serves one mod at a time. Should another mod occupy it, Proceed and Cancel may be invisible, and the held command ends up refused after 10 minutes. Anyone depending on Blast Radius should follow the README's advice and use a wider terminal or switch the other mod off.

**Coverage gaps.** Detection works on the command's text, without full shell parsing. A delete issued through `xargs rm`, `find -delete` or a script that calls `rm` is missed. The same goes for `eval`, `bash -c "..."`, `$(...)` and aliases, and for wrapped forms like `doas rm`, `env -i rm`, `time -p rm` and `timeout 5 rm`.

**False alarms.** Expect the occasional hold on a harmless command. The README's example is a commit whose message happens to include `; rm -rf`.